The operations manager of an accounting practice wants the tax team and the audit team to get different tools and skills inside the Claude Office add-in. One manifest goes to everybody, so she asks her developer how the settings could differ by person.

The answer is the `bootstrap_url` manifest key, supported by the `claude-for-msft-365-install` plugin. It points to an HTTPS endpoint that the organization hosts itself. When the add-in starts, it fetches JSON for the current user from that endpoint, which can carry provider keys, `mcp_servers` and `skills`. Whatever the response contains overrides the manifest's values for that user. The add-in fetches the URL exactly as written, so the developer must enter the address in the form the endpoint expects. The plugin's `/claude-for-msft-365-install:bootstrap` command covers hosting such an endpoint.